**Q: Injection volume, wavelength, flow rate, gain: which ASM document, and what field names, in the instrument-data-to-allotrope skill?**

These are settings, so they go in `device-control-aggregate-document`. The Field Classification Guide in Anthropic's instrument-data-to-allotrope skill (bio-research plugin) places any configurable instrument parameter that affects measurement in that Allotrope Simple Model (ASM) document. The guide lists these fields and example values:

- Injection volume uses `sample-volume-setting` (10 µL).
- Wavelength uses `detector-wavelength-setting` (254 nm).
- Temperature uses `compartment-temperature` (37°C).
- Flow rate uses `flow-rate` (1.0 mL/min).
- Exposure time uses `exposure-duration-setting` (500 ms).
- Detector gain uses `detector-gain-setting` (1.5).
- Illumination uses `illumination-setting` (80%).

In the ASM hierarchy, this document is nested inside each individual measurement document.